**Configure** is the button that signals existing access to Enterprise Frontier Safeguards (EFS), which is in beta on Claude Platform. It appears with **Enterprise Frontier Safeguards** on the Programs page of the Claude Console once the organization has access. Access normally comes from an Organization Admin accepting the terms, but an Anthropic account team can also give it to an organization. When the account team has already done so, the step of accepting the terms is skipped.